**Informatica Catalog Discovery: an overview**

Informatica Catalog Discovery is a plugin listed in the Claude marketplace on claude.com. It takes the form of an MCP server, and its job is to let AI agents discover and explore the enterprise data assets held in Cloud Data Governance and Catalog, which is abbreviated CDGC. The listing calls the server "the AI agent's gateway to discovering and exploring enterprise data assets" within CDGC.

According to the marketplace listing, an agent connected to the server can do three things. It can search the CDGC catalog, phrasing its query either in natural language or as structured keywords. It can retrieve comprehensive metadata about an asset. It can also understand how data assets relate to one another.

The server exposes two tools, and their names are `get_asset_details` and `search_assets`.

The listing also explains what these capabilities are for. In its words, the server "enables LLMs to ground their responses in governed, accurate enterprise data context." An LLM is a large language model, and the claim is that such a model can base its answers on what the catalog records about an enterprise's data. This statement of benefit is the listing's own description of the plugin.